**Q: I've got a little Node server I want to ship inside my Cowork plugin, and I also need to reach a hosted API with a bearer token. Which fields does each one need in `.mcp.json`?**

Going by the examples in Anthropic's create-cowork-plugin skill, the local Node server is a stdio server and is given `command`, `args` and `env`. The hosted API fits the HTTP type, which uses `"type": "http"` with a `url` and can set `headers` such as an `Authorization` header. The third type, SSE, uses `"type": "sse"` with a `url`; the skill's Asana example points to `https://mcp.asana.com/sse`. Here are the stdio and HTTP examples together:

```json
{
  "mcpServers": {
    "my-server": {
      "command": "node",
      "args": ["${CLAUDE_PLUGIN_ROOT}/servers/server.js"],
      "env": {
        "API_KEY": "${API_KEY}"
      }
    },
    "api-service": {
      "type": "http",
      "url": "https://api.example.com/mcp",
      "headers": {
        "Authorization": "Bearer ${API_TOKEN}"
      }
    }
  }
}
```